**Worked example: a tiered addition lesson**

Suppose a teacher asks the `k12-lesson-plan-creation` skill, from Anthropic's anthropics/k12-teacher-skills repository, for an addition lesson with leveled student materials. The skill's output contract governs several parts of the result.

The three versions of the student page are labeled Group A, Group B and Group C, where A means below, B means at and C means above grade level. Students see the group letter, while the wording about levels stays in the teacher-facing documents.

In the lesson plan, the supports for the three groups are parallel variants. They are set side by side so the teacher can compare them, each about 25 words or fewer, and never as a run of multi-sentence paragraphs. Tiered look-fors and per-phase differentiation get the same treatment.

The numbers in the lesson's context are worded once and reused identically, which keeps the documents from drifting apart. If the plan describes a set of tasks, the student pages carry that same count, the same numbers and contexts, and the same reading level and cognitive load. The exit ticket reads word for word the same on the student page, in the plan and on the observation template.

The exit-ticket sort places student responses into buckets, and those buckets must partition the answers. A student who writes 17 + 24 = ? and one who writes 24 + 17 = ? have given equivalent forms of one answer, so both belong in the same bucket, and no example response fits two buckets.

The worked example in the plan is final say-aloud text, with every step decided in advance. Each answer space sits under a prompt naming what goes in it, with rows matching the count requested.